**Thinking of alerting whenever `claude_chat_viewed` events drop to zero, as a cheap data-loss detector for our Compliance API pipeline. Good idea?**

That alert would be unreliable, because activity volume in the Activity Feed is not a completeness check. The `claude_*_viewed` types, `claude_chat_viewed` among them, follow the loading pattern of each Claude app. A stretch of time can contain chat messages and no `claude_chat_viewed` activities without anything being lost.

Base your confidence on the mechanics of the export instead. Paginate the traversal fully, until `has_more` is `false`. Then rely on the overlap or reconciliation pass used with window polling, the pattern in which you periodically query time ranges bounded by `created_at.gte` and `created_at.lt`.